Between October 2024 and July 2025, Claude's tool for viewing and editing text files received four change log entries. Counting backward, July 28, 2025 brought `text_editor_20250728`, and April 29, 2025 brought `text_editor_20250429`. Before those, March 13, 2025 was the date logged for `text_editor_20250124`, and October 22, 2024 saw the initial release, `text_editor_20241022`. Together they form the version history of the text editor tool.